A site reliability engineer has stored credentials in GitHub for Anthropic's Long-Horizon Coding Agent Demo, yet wonders where the running agent gets its own API key and GitHub token. The agent reads them at runtime from AWS Secrets Manager. Each name includes `{env}`, the environment name, which defaults to `reinvent`.

- `claude-code/{env}/anthropic-api-key` holds the Anthropic API key and is not needed if using Bedrock.
- `claude-code/{env}/github-token` holds the default GitHub personal access token (PAT), used as a fallback.
- `claude-code/{env}/github-token-{org}` holds an optional PAT specific to one organization.

With the default environment, the fallback token is therefore stored as `claude-code/reinvent/github-token`. If she runs the agent through Bedrock, she can skip the Anthropic key.